**Can a plugin version's contents be edited after upload?**

*I cache plugin archives and wonder how often to refresh each one.*

Never refresh them. In the Claude Enterprise Plugins API, the files of a version do not change, so a good copy stays valid. Every archive download also counts toward the API's limit on read requests, which makes repeats wasteful. Fetch each version a single time.

New content arrives as new versions. Watch the plugin's `served_version_id` and `latest_version_id`. Whenever either holds an ID you haven't seen, call `GET /v1/organizations/plugins/{plugin_id}/versions`, compare the list with your cache, and download only the versions you lack.